A high school chemistry teacher hears from a colleague that lab handouts can be turned into shareable links straight from a Claude conversation. Before setting anything up, he wants to know what he needs in place and how the sign-in works.

The tool his colleague means is grtwo-docs, a plugin in the Claude marketplace that publishes Markdown or HTML as public or restricted links. It has two prerequisites. First, it connects with OAuth, a standard way of authorizing one service to act with an account on another, and the account used is the teacher's own grtwo-docs account. Second, the plugin requires a Pro or Pro Plus subscription. With the subscription in place and the OAuth connection made, he can publish handouts from Claude and receive a URL for each one to share with students.